`AWS_SESSION_TOKEN`, `AWS_SECURITY_TOKEN` and `AWS_CREDENTIAL_EXPIRATION` change what an SSH `ProxyCommand` receives in Claude Desktop on macOS and Linux. If your shell exports any one of these three variables, the `ProxyCommand` doesn't get the shell's AWS credentials, and it doesn't get `AWS_REGION` or `AWS_PROFILE` either. An `aws` command in that `ProxyCommand` can then fail with `You must specify a region` or `Unable to locate credentials`.